**Getting a hook into every session on a self-hosted runner**

Every session a Claude Code self-hosted runner starts is seeded from the runner host's `~/.claude/` directory, so that is where a hook has to live to reach all of them. The reply-capturing Stop hook for end-to-end tests follows this rule. Its registration gets merged into the host's `~/.claude/settings.json`, while the shell script itself goes to `~/.claude/hooks/e2e-stop-hook-capture.sh` with executable permission. Use it on test runners only. Self-hosted environments are available in public beta to Team and Enterprise plans.